`vault_ids` goes by a different spelling in several SDKs for Claude Managed Agents (beta): `vaultIds` in Java, `vaultIDs` in PHP, `VaultIds` in C# and `VaultIDs` in Go. Whatever the spelling, it is supplied when a session is created and references a vault containing stored OAuth credentials. It applies when the agent uses MCP tools that require authentication. In Python, the call looks like this (most session samples need changes on Amazon Bedrock):

```python
vault_session = client.beta.sessions.create(
    agent=agent.id,
    environment_id=environment.id,
    vault_ids=[vault.id],
)
```